The directive `using Anthropic.Exceptions;` brings the exception types of the Anthropic C# SDK for the Claude API into scope. That namespace defines `AnthropicRateLimitException`, `Anthropic5xxException` and `AnthropicApiException`. Those three are not the complete list, since the namespace contains other exception types as well.

```csharp
using Anthropic.Exceptions;

try
{
    // Claude API call
}
catch (AnthropicRateLimitException)
{
    // handle this case
}
```